A sign-in app is what a developer creates in the Claude Console to support signing in with Claude, a feature that launched in beta on December 16, 2026. With it, the developer's users can sign up or sign in with their Claude account from a connector, an app, or a website. As of that launch, creating the app took no access request. The developer could test it with up to 10 test users and then publish it for review.